**Migration plan: moving a multi-customer Claude API service onto user profiles**

*Current state.* Our document-summarizing service sends all customers' requests through one organization and labels them with `metadata.user_id`. That field is free text, and it is the most that separates customers on a platform without user profiles. Since Anthropic applies automated safety classifiers to API traffic, one customer's requests can currently bring an enforcement action on the whole organization.

*Target state.* Each end customer has a Claude Platform user profile, a record that lets Anthropic attribute requests to that customer.

**Phase 1: classify.** A platform offering end customers Enterprise Frontier Safeguards, or zero data retention on certain models, classifies each offering first, because the result sets the number of profiles needed. If either applies to us, this phase blocks the next ones.

**Phase 2: agree on the request body.** Customer details go in `external_user_details`, and our own labels go in a top-level `metadata` object beside it. The shape we'll send to `POST /v1/user_profiles`:

```json
{
  "external_user_details": {
    "entity_type": "individual",
    "reference_id": "user-4821",
    "account_status": "active",
    "email_hash": "8fac453d04351152e705c17d1ce2a0f079400e2a0edf662e97d803427fd608c9"
  },
  "metadata": {
    "plan": "pro"
  }
}
```

The object can also take `country` (`"ES"`) and `onboarded_at` (`"2026-03-15T10:00:00Z"`); we can add them where we hold the values.

**Phase 3: backfill.** Create profiles for existing customers, store each returned `uprof_` ID, and send it on that customer's requests.

**Phase 4: billing check.** We expect no price or billing change from profiles alone. Should we use Linked billing, the profile also becomes the way we identify which customer is billed.